Requests to Claude from a wedding-planning startup come from four places: a founder's laptop, an automated test pipeline, an iPhone app for couples, and a rented server. The founder asks whether one login should cover all of them.

Every request to the Claude API carries a credential, which tells the API who is calling, such as a person or a service account in the organization. For accounts and organizations in the Claude Console (`platform.claude.com`), code has four ways to authenticate, and the choice depends on where it runs:

- **CLI sign-in** suits the laptop.
- **Workload Identity Federation** suits CI, or a server or cluster with an identity provider (a service that issues the workload a signed token).
- **App Attest** suits the iOS app, and macOS apps too.
- **A Developer API key** suits a server with no identity provider, or a tool that asks for a key.